**Q: I called `StartRawRecording()` in my Zoom Windows app and went looking for the output file. It saves a recording somewhere on disk, doesn't it?**

It doesn't. In the Zoom Windows Meeting SDK, `StartRawRecording()` creates no recording file on disk; it only enables raw data capture through SDK callbacks. The call is still mandatory for raw recording: the Zoom plugin's raw video capture guide, in Anthropic's knowledge-work-plugins repository, flags as critical that it must be made before video data can be captured. Calling it requires host or co-host permissions, or special SDK app privileges. If it returns `SDKERR_WRONG_USAGE`, missing permissions may be the cause.